The Meeting SDK Unreal 5-Minute Preflight Runbook, in the Zoom plugin of Anthropic's knowledge-work-plugins repository, covers cleanup and upgrade posture in its fifth step. It tells developers to leave the meeting and release SDK resources cleanly, to remove listeners and subscriptions during component or app teardown, and to re-check Zoom's quarterly version enforcement windows before release updates.